**Hi all! I just wrapped up a big client job that I ran in a classic Claude project, and my project list is getting crowded. The client may come back next year, though. Should I delete it and rebuild later, or is there something gentler?**

Archive it. Deleting a Claude project permanently removes it together with its chats, files, and instructions, and none of that can be restored. Archiving declutters your list while preserving the project knowledge, and you can still open its conversations. When the client returns, unarchive the project and it comes back exactly as it was.

Archiving doesn't remove members or reset sharing permissions, so if you shared the project on a Team or Enterprise plan, revoke access in its sharing settings as needed.